An operations analyst at a property agency is writing an internal guide for colleagues who will send agreements for signature from Claude. She needs the exact names of the actions that prepare a document and get it out the door.

The RIA Sign plugin, which handles electronic signing via WhatsApp, lists eight tools for drafting, uploading and sending documents:

- `analyze_contract`
- `generate_contract`
- `request_upload_url`
- `upload_file`
- `send_document`
- `send_contract_text`
- `send_structured_contract`
- `send_template`

These sit alongside the plugin's stated abilities: sending a PDF to one or more signers, drafting a contract from a plain-language description, sending contract text the user already has, and reusing saved templates. Her guide should carry one caution next to the four tools whose names begin with `send_`: sending a document through RIA Sign dispatches real WhatsApp messages to the signers.